**Q: Reviewing a teammate's pull request that adds `strict: true` to our Claude tools. When is that flag justified?**

That flag turns on strict tool use in the Claude API, which makes Claude's tool inputs follow the tool's JSON Schema. Approve it if any of these four needs applies:

- The tool's parameters have to be validated.
- The tool is part of an agentic workflow.
- The function behind the tool needs type-safe calls.
- The tool is complex and has nested properties.

Check three things during the review. The model must support the feature (`claude-opus-5-6` does), and each `input_schema` must stay within the supported subset of JSON Schema. Also confirm that the flag isn't set on `computer_toolset_20260801` or `browser_toolset_20260801`, because a request that sets it on either entry is rejected.